No cloud credentials sit on end-user machines and no shared keys need rotating when employees log in with their usual work account. That account can come through Microsoft Entra ID, Workforce Identity Federation, IAM Identity Center, or any OpenID Connect (OIDC) provider, with Okta as one example. Anthropic described this on June 22, 2026 as the way staff sign in to Claude Desktop on AWS, Google Cloud, and Microsoft Foundry.